**Q: Is there a cheaper mode for Claude API calls when I'm fine getting answers later? What do I give up?**

Yes: the Message Batches API, at `POST /v1/messages/batches`. You submit Messages API requests as a group, and they are billed at 50% of standard prices. What you give up is the immediate reply, because processing is asynchronous: you create the batch, check on it, and collect the output once it has ended. Most batches are complete within 1 hour, but the maximum is 24 hours, so set any deadline against the 24-hour figure. That trade suits offline work such as tagging a backlog of documents, and it does not suit a user who is waiting in a chat window.